**Our receiver sits on a private network behind an internal hostname. Will Claude Managed Agents webhooks reach it?**

No. A Managed Agents (beta) webhook URL has three requirements: it uses HTTPS, it's on port 443, and its hostname is publicly resolvable. An internal-only name fails the last one.

Publishing a DNS record that points at the private address doesn't help. When Anthropic connects and the URL resolves to a non-public IP, the endpoint is switched to `disabled` on the spot, and its `disabled_reason` reads `auto-disabled: endpoint URL resolved to an invalid address`.

Give the receiver a public hostname that resolves to a public IP. If the endpoint was already disabled, re-enable it in Console after the fix, and note that events emitted while it was off aren't replayed.